Windsor Local Business is the connector that comes with the Windsor.ai for Local Business plugin in the Claude marketplace. It connects to `mcp.windsor.ai`. The connector's name is slightly shorter than the plugin's, and it is one component among several in a package built for running a local business's online presence from Claude through Windsor.ai.